The Building Effective Agents Cookbook in the `anthropics/claude-cookbooks` GitHub repository presents its detailed examples as Jupyter notebooks. Among them are `basic_workflows.ipynb`, titled Basic Workflows; `evaluator_optimizer.ipynb`, titled Evaluator-Optimizer Workflow; and `orchestrator_workers.ipynb`, titled Orchestrator-Workers Workflow. The README in `patterns/agents` links all three under its Getting Started heading.